A fixed two-minute wait followed by an unconditional shutdown is how a tailoring marketplace's script retires the container that uses the outgoing credential. If the replacement never logged in, the order-status assistant would be left with nothing.

The Docker Compose connect token switch for a Claude Enterprise MCP tunnel makes the removal conditional. In the shell where `OLD` holds the original tunnel client's container and `NEW` the second one's, run:

```bash
sleep 5; docker logs "${NEW:?}" 2>&1 | grep "at capacity" ||
  { docker logs "$NEW" 2>&1 | grep "relay authenticated" && docker stop "$OLD" && docker rm "$OLD"; }
```

The old client is stopped and removed only when the new client's logs contain `relay authenticated` and not `at capacity`.

- **`relay authenticated`:** continue.
- **Nothing:** run it again.
- **Nothing a second time, or `at capacity`:** remove the second client. Read the cause with `docker logs "$NEW"`, then run `docker rm -f "$NEW"`.